**Tying reasoning to its origin**

Reasoning generated at one point in a Claude API conversation stays bound to the circumstances of that moment. If Claude Mythos 5.2, a model with preserved thinking, reasons after the fourth message, the resulting `thinking` block is linked to those four messages, to the top-level `system` prompt and to the set of `tools` in the request, as well as to Claude Mythos 5.2 as its author. The field that carries this record of conversation and model is the block's `signature`.